**Q: curl to the Claude Messages API works until I paste in `block_binding`. Then it says the input isn't permitted. Typo on my side?**

More likely a missing header. `thinking.block_binding` belongs to a beta, and the Claude API accepts it only when the request also carries:

```http
anthropic-beta: thinking-binding-controls-2026-08-01
```

Leave that line out and, today, you get a 400 whose message ends in `block_binding: Extra inputs are not permitted`. The error concerns the field itself. It is no sign that the preserved-thinking check ran, meaning the check that matches each replayed thinking block against the conversation that produced it. You have learned nothing yet about your history, good or bad. Add the header, resend, and read that response instead.